**Q: The linked workspace was created without errors. Can I flip production traffic over, or is there a check to run first?**

Test first. Before real traffic goes through a customer-linked Enterprise Frontier Safeguards (EFS) workspace on Claude Platform, send test requests through that workspace using the customer's user profile ID. The goal is to confirm that the bucket attach took effect and that objects arrive.

Your customer does the second half of the check by looking in their bucket for the new objects. With Google Cloud Storage, they look in the customer's own folders. Allow some time, because new objects can be slow to appear on both Amazon S3 and Google Cloud Storage. Move real requests over once the test is confirmed.